`bundle_on_call` and `bundle_attachment_not_supported` share a trait among the Bundle errors of the Claude Tag API, which is in beta for Claude Enterprise organizations only. Each comes back with status `400` even when the request would have changed nothing. The remedy in both cases is to make the change in claude.ai. There is one exception: when a Bundle has an unsupported attachment, its credentials can still be deleted with the API.